A tax-preparation startup bundles a helper called `analyze_form.py` with its instructions for Claude, and the only mention of it is the bare file name. That leaves open whether the file is meant to be executed or studied. The bundle is an Agent Skill, a directory with a `SKILL.md` file and scripts, and Skill instructions should make execution intent clear for every script.

Wording carries the distinction. "Run `analyze_form.py` to extract fields" directs Claude to execute the script. "See `analyze_form.py` for the extraction algorithm" directs Claude to read it as reference, which suits complex logic. Running is the most common case and is preferred for most utility scripts because it is more reliable and efficient, with only the output consuming tokens. The startup wants the extracted fields, so its instruction should use the "Run" phrasing.